Amara built a library assistant on the OpenAI Agents SDK, with a Python function under `@function_tool` that calculates late fees. The fee rule has been tested, and she fears that moving to Claude means rewriting it.

In the Claude Agent SDK, the equivalent of `@function_tool` is a pair: the `@tool` decorator, which defines the tool, and `create_sdk_mcp_server`, which bundles tools into the in-process server that is passed to the agent. The logic inside her function doesn't change. Only the wrapper does.

```python
import json
from claude_agent_sdk import create_sdk_mcp_server, tool

@tool("late_fee", "Calculate the late fee for an overdue book.", {"days": float})
async def late_fee(args):
    result = {"fee": min(args["days"] * 0.25, 10.0)}  # same rule as before
    return {"content": [{"type": "text", "text": json.dumps(result)}]}

library_server = create_sdk_mcp_server(name="library", tools=[late_fee])
```

Her fee calculation carries over intact, while the decorator, the arguments and the return value take the new shape.